Wei, a backend developer, has installed two Claude Code customizations from different authors, and both act on tool calls. He worries that they will collide, and he wants to know which one acts first.

Both are mods, TypeScript functions that hook into events Claude Code emits, such as calling a tool. In the design Anthropic announced on October 1, 2026, several mods that hook the same event run in the order they load. The first mod to load sees the event first and sees the result last.

Suppose Wei's mod A loads before mod B. Mod A receives the tool call first, then mod B receives it. The result reaches mod B before it reaches mod A. Anthropic says this ordering is what lets users stack mods from different authors.